**Q: I assume I have to stand up Neo4j before trying the Claude Cookbook knowledge graph example?**

You don't. "Knowledge graph construction with Claude" runs entirely in memory, with no database of any kind. Its Python setup imports the networkx graph library:

```python
import networkx as nx
```

The graph it builds, with entities as nodes and typed relations as edges, exists only in memory, and the demo corpus is six short Wikipedia summaries. A database becomes relevant when you need to scale. At that point the guide's techniques transfer directly to Neo4j, to Neptune, or to an adjacency table in Postgres, so Neo4j is one of three named options for later and is not a requirement for getting started.